The Compliance API switch sits above the keys on the API keys page at admin.claude.com, the parent organization console of Claude centralized management (in beta on Enterprise plans). It turns the Compliance API on or off for every organization under the parent. Turning it on also starts compliance event logging for all of those organizations. While the switch is off, existing API keys can't use compliance scopes, and an admin who doesn't see those scopes while creating a key should turn it on first.